A search tool returns an article, and buried in it is a line telling the assistant to ignore its earlier rules. Where the application puts that article matters. Inside a `tool_result` block is the correct location, backed by continued jailbreak and prompt-injection mitigations. Copied into a `role: "system"` entry, the line gains the operator's authority, because supported models such as Claude Opus 5.6 follow system content as operator instructions. For this reason, mid-conversation system messages in the Claude Messages API should never directly hold untrusted text like web content, retrieved documents, or raw tool output.